A dog groomer has worked for years on word of mouth, and new customers keep asking where they can find her online. She once asked for help and ended up with a folder of code she had no idea how to use. She wants an address she can give people.

Instant Website by WeInc, a plugin listed in the Claude marketplace, is meant for this case. WeInc's listing says it turns a sentence about a business into a real website on the internet: "a live link anyone can visit, not a mock-up or a code file." The groomer adds it to Claude, says "make me a website" and describes her business in a sentence. After she approves the preview, the result is a public link on a weinc.app address.